A translation agency graphs sign-outs by its linguists, many of whom use a partner bureau's email domain. Their line stops on November 13, 2026, and the older points all list the address `0.0.0.0` and the browser `UNKNOWN`.

Both effects come from the Activity Feed of Claude's Compliance API. Sign-outs are account-level activities, which the feed records only for members on domains the parent organization has verified. Until about 17:00 UTC on that date, it could also record them for members on other domains, and those records stay in the feed. For a member on an unverified domain they carry placeholders: `ip_address` is `0.0.0.0`, `user_agent` is `UNKNOWN`, and in `claude_user_settings_updated` every `previous_value` and `current_value` is `null`. Verifying the bureau's domain restores most of these details, though not necessarily all, and extends any SSO requirement of the parent organization to that domain.